Two agent sessions in an event-planning app share a guest-list file, each in its own sandbox. One adds a name, and the other keeps reading the old list for a while. The developer wants that lag shorter.

In Claude Managed Agents self-hosted sandboxes (beta), the SDK's `EnvironmentWorker` reconciles a memory store with local files after tool calls, at most once per sync interval. A change appears in another running session only after both have synced. The interval defaults to 15 s, and the minimum is 5 s.

Units differ by language: `memory_sync_interval` takes seconds in Python, `memorySyncIntervalMs` takes milliseconds in TypeScript, and `MemorySyncInterval` takes a duration in Go. In TypeScript:

```typescript
new EnvironmentWorker({ client, environmentId, environmentKey, workdir: "/workspace", memorySyncIntervalMs: 5_000 })
```

A shorter interval narrows the window in which memory is stale, and it costs more memory-store requests.